**`BetaAutoResumeMiddleware` (Anthropic Python SDK)**

`BetaAutoResumeMiddleware` is a client middleware in the Anthropic Python SDK that finishes a turn Claude stopped early. Three stops trigger it: reaching `max_tokens`, hitting the server timeout, and `pause_turn`. In each case the middleware sends a follow-up request that continues where the response left off, so a single call in your code returns the whole turn.

```python
from anthropic import Anthropic, BetaAutoResumeMiddleware

client = Anthropic(middleware=[BetaAutoResumeMiddleware(max_resumes=3)])
```

Some requests are out of its reach. The Claude API cannot resume most requests that have a small `max_tokens`, `stop_sequences`, an output format or a strict tool.